A content manager is migrating 300 articles, with one agent per article. Watching the run on her laptop, she notices that only a handful are being worked on at any moment, and she wonders whether the rest were dropped.

She is seeing the normal limits of a Claude Code dynamic workflow, the feature in which a script written by Claude spawns subagents in the background. The runtime keeps up to 16 agents running concurrently, and fewer on machines with limited CPU cores, which may explain the low number on her laptop. Work planned beyond the concurrency limit is queued until a slot frees up, so the remaining articles are waiting their turn.

A separate ceiling applies to the whole run, which is capped at 1,000 agents. Her 300 fit, with room for a second agent to verify each article.